**From intake to finished file: the six steps of the Clinical Trial Protocol skill**

The Clinical Trial Protocol skill in the GitHub repository anthropics/healthcare is a Claude Code skill that produces preliminary protocols for device or drug trials. Its workflow runs in six steps, numbered from 0 to 5, and each step has one output file.

**Step 0, Initialize.** The skill collects information about the intervention, such as whether it is a device or a drug and what the indication is. The result is `intervention_metadata.json`.

**Step 1, Research.** It searches ClinicalTrials.gov and finds FDA guidance. The findings go into `01_clinical_research_summary.json`.

**Step 2, Foundation.** Drafting starts here with sections 1-6 of the protocol, which cover the summary, objectives, design and population. They are written to `02_protocol_foundation.md`.

**Step 3, Intervention.** Sections 7-8 follow, dealing with administration and dose modifications. Their file is `03_protocol_intervention.md`.

**Step 4, Operations.** The remaining sections, 9-12, address assessments, statistics and regulatory matters, and they are saved as `04_protocol_operations.md`.

**Step 5, Concatenate.** All sections are combined into the final protocol, `protocol_complete.md`.

The file names show a pattern. Steps 0 and 1 gather information and write JSON files, whereas steps 2 through 5 write Markdown. Steps 1 to 4 carry their step number as a prefix (`01_` to `04_`), and the first and last outputs have no prefix. Twelve protocol sections are drafted across three steps: six in Foundation, two in Intervention and four in Operations. The assembled document remains preliminary and does not amount to FDA or institutional review board (IRB) approval.